**Why the same history edit was never checked on Claude Opus 5**

An app on the Claude API rewrote its system prompt every turn while using Claude Opus 5, and nothing examined its resent thinking for changed context. That model doesn't run such a test, and its thinking blocks aren't subject to one. Once the app both generates thinking with Claude Sonnet 5.6 and sends it back to that model, the test applies, since producer and recipient each have preserved thinking. It is the prefix check, active on the Claude API and some cloud platforms.